**Tool result clearing and compaction in requests with strict tools**

Tool result clearing and compaction at a token threshold are two Claude API features that a bad strict tool call can interrupt. A strict tool is one defined with `strict: true`, which makes Claude's inputs follow the tool's JSON Schema. When a call to such a tool doesn't match that schema, or when a call names a client tool that wasn't supplied, either feature might not run again until the application sends its next request.